Marcus maintains a whiteboard-style app for an architecture studio's Zoom reviews. He planned to store each participant's comments under their user ID, but a client who joined without a Zoom account had no ID at all.

That result is expected in the Zoom Apps SDK. The Guest Mode example in the Zoom plugin, part of Anthropic's knowledge-work-plugins repository, calls this the Unauthenticated state, which covers external guests with no Zoom account. For these guests, `getUserContext`, the call that reports on the current participant, returns minimal data with no user ID, and API use is very limited.

```javascript
const user = await zoomSdk.getUserContext();
```

Marcus can't key anything on a user ID for this client. The example's approach is to show such a participant a guest view with read-only or minimal content and an authorize button.